`deletion_not_run` responses from the Compliance API do not have one fixed retry rule. This 503 error code means that a project or file delete in the new projects experience could not run, and the `x-should-retry` response header tells you what to do next. A value of `true` calls for retrying with exponential backoff, bearing in mind that the condition can last for a while. A value of `false` means stop, since another attempt returns the same response.